**I changed the SAML email attribute in Okta and Claude logins still fail. Wasn't that the fix?**

That was half of it. To resolve an Okta SSO/SCIM email mismatch (Enterprise plans and Console organizations using SCIM provisioning), both mappings must be updated. The safest target is `user.email`, Okta's canonical email field.

1. In Provisioning → To App → Attribute Mappings, change the email (or `userName`) source to `user.email`.
2. For SAML, set the email attribute to `user.email` in Sign On → SAML Settings → Attribute Statements.
3. For OIDC, map the email claim to `user.email` in Sign On → OpenID Connect ID Token → Claims.
4. Click "Save."

Verify that the email field is populated for everyone, then run a full re-sync with "Force Sync", because an incremental sync won't update existing records.